The conformance test suite at github.com/modelcontextprotocol/conformance is the tool for measuring how well an SDK conforms to the Model Context Protocol (MCP). Every official MCP SDK runs the suite against its default branch and publishes the results. The pass rates that the MCP SDK tiers demand, 100% for Tier 1 and 80% for Tier 2, refer to tests from this suite.